Omar noticed something odd in his project-setup wizard. A user picked options for two of Claude's questions and typed a custom database name for the third, yet Claude never got the two picked options.

His Claude Agent SDK callback had put the typed text into the `response` field of the `AskUserQuestion` reply. When `response` is set, Claude receives "The user responded: …" instead of the per-question answer list, so the other selections are not passed along as answers.

Free text that belongs to one question, such as an "Other" entry, goes in `answers[question]`, keyed by that question's text. Omar leaves `response` unset and has his TypeScript `canUseTool` callback return this, where `answers` already holds the picked labels and `typedText` is the user's entry:

```typescript
answers["Which database should I use?"] = typedText;
return {
  behavior: "allow",
  updatedInput: { questions: input.questions, answers }
};
```